# What survives when access is revoked in Claude Enterprise

Revoking access in a Claude Enterprise (claude.ai) organization involves several separate actions, and each one leaves something in place. Knowing the remainder tells an administrator which further step is needed.

**Signing out everywhere leaves the ability to return.** The Admin API's sign-out operation, which is in beta, terminates a member's sign-in sessions, trusted devices and OAuth tokens for the organization. The person is still a member and may sign in again at once. Lasting exclusion takes removal from the organization or, when the organization requires single sign-on, a disabled account at the identity provider.

**Disabling the identity provider account may leave open sessions.** Claude sessions that were started earlier might continue after the account is disabled. The two gaps are closed by sequence: sign the person out of the identity provider, next sign them out of Claude, and finish by removing them or disabling the account.

**Removing a person leaves their Admin API keys.** An Admin API key is the property of the organization, not of the individual who made it, and one created in claude.ai never expires. Removal, or deprovisioning through the identity provider, stops the creator's personal access while the key continues to authenticate. Lowering the creator's role has no effect on the keys either: each remains active with the scopes it originally had.

**An unanswered invite leaves a seat occupied.** On a plan with a finite seat pool, a `pending` invite keeps its seat reserved until it is withdrawn or expires. Plans without a seat pool lose nothing to invites.